Consider two agents in Claude Managed Agents that live in one workspace. The first should keep a fixed inference geography regardless of the workspace default, and the second should simply go along with that default. The second agent needs no geography setting at all, since an unpinned agent takes the workspace default. The first needs a pin: `inference_geo` set in its model configuration. Pinning is part of data residency, offered for Managed Agents on select models through the Claude API and Claude Platform on AWS.